# Glossary: Class Names in the Anthropic Java SDK's Platform and HTTP Layers

These entries cover types that a Java developer meets when changing where, or how, the Anthropic Java SDK sends Claude API requests.

**`AnthropicClientImpl`, `AnthropicClientAsyncImpl`.** The synchronous and asynchronous client implementation classes. An application that brings its own HTTP client constructs one of them with that client class.

**`FoundryBackend`.** The backend (platform-specific connector) for Microsoft Foundry. Its artifact is `com.anthropic:anthropic-java-foundry`, and either `FoundryBackend.fromEnv()` or `FoundryBackend.builder()` creates it.

**`GoogleCloudBackend`.** The backend for Claude Models on Google Cloud (Anthropic managed). It lives in `com.anthropic:anthropic-java-google-cloud` and is in beta. It is not the class for the Google managed offering.

**`Headers`.** The type that `headers()` returns on an `HttpResponseFor` object.

**`HttpClient`.** The interface that a completely custom HTTP client must implement. A project taking this route swaps its `anthropic-java` dependency for `anthropic-java-core`, writes the implementing class, and builds `AnthropicClientImpl` or `AnthropicClientAsyncImpl` with it.

**`HttpResponseFor<Message>`.** The raw response wrapper in `com.anthropic.core.http`, returned by `client.messages().withRawResponse().create(params)`. Calling `statusCode()` yields an `int`, calling `headers()` yields the HTTP headers, and calling `parse()` turns the body into a typed `Message` when the application still wants one.

**`VertexBackend`.** The backend for Claude Models on Google Cloud (Google managed), published in `com.anthropic:anthropic-java-vertex`. The operator named in parentheses separates the two Google entries: Google managed means `VertexBackend`, and Anthropic managed means the beta `GoogleCloudBackend`.